**Narrowing what Claude can reach in Microsoft 365**

To keep the Microsoft 365 connector for Claude away from a type of resource, a Microsoft Entra admin withdraws the matching Microsoft Graph permission. Removing a single permission doesn't always end the access, because Graph permissions can overlap: SharePoint files also fall under Files.Read.All. The change is made at entra.microsoft.com under Enterprise Applications. With the application type filter cleared, search for "M365 MCP Server for Claude," open Permissions and the Admin consent tab, click the "…" button for the permission, and select "Revoke permission."